Where a company runs Claude decides which permission its applicant must hold. Someone working through Google Cloud on the Anthropic managed offering of Claude Models needs `roles/claude.admin` on the project whose Claude organization is applying, and this role allows opening the Claude Console from Google Cloud. Someone on Claude Platform on AWS chooses the Console's Admin role while signing in from the AWS Console. Someone on Claude Platform must be Organization Admin of the applying organization. These roles are prerequisites for requesting Enterprise Frontier Safeguards (EFS), a beta program.